Stream-first is the ordering rule for Claude Managed Agents sessions: open the event stream, then send the `user.message` while that stream is live. It exists because a stream delivers only the events that occur after it opens. With the TypeScript SDK's `beta` namespace, `events.stream` is therefore awaited before `events.send`.

```typescript
// 1. Open the stream
const stream = await client.beta.sessions.events.stream(session.id);
// 2. Send while the stream is live
await client.beta.sessions.events.send(session.id, {
  events: [{ type: "user.message", content: [{ type: "text", text: "..." }] }],
});
```